**Seeing which proxy and client certificate a session uses**

Mei is a data analyst in the middle of an interactive Claude Code session. A colleague on the help desk asks which proxy she is going through and whether her client certificate was picked up. She doesn't want to dig through shell profiles.

The `/status` command answers both from inside the session:

```text
/status
```

The **Proxy** row shows the active proxy URL. A value that Claude Code can't parse is marked there as invalid and ignored.

The **mTLS client cert** and **mTLS client key** rows cover mutual TLS, where the client presents its own certificate. They appear only when those files loaded. If Mei configured the files and a row is missing, the load failed. The reason is in the debug log, which `claude --debug` writes to `~/.claude/debug/<session-id>.txt`.